Sending OpenTelemetry or OTLP traces and spans out of an LLM app, agent or RAG pipeline is a task with its own skill in the DeepEval plugin for Claude. A request of that kind is the stated trigger for the skill, which takes raw OpenTelemetry traces from the AI application and exports them to Confident AI's Observatory. The skill's name is `deepeval-otel`, and it is separate from `deepeval-tracing`, which uses DeepEval's native tracing.